Whether to fix validation problems right away or move on to testing is a decision the plugin-dev workflow puts to the user who is building a Claude Code plugin. To inform that choice, Claude reports two counts, one for critical issues and one for warnings. Ahead of the question it gives an overall quality assessment, notes the issues that remain, and summarizes the validation results. This exchange is the final part of Phase 6, Validation & Quality Check, in the `/plugin-dev:create-plugin` command.